**I'm new to Claude Managed Agents and want to try it through Terraform. Which sample is the basic one, and is there one for an agent that runs on a timer?**

The Anthropic Terraform provider's repository, `anthropics/terraform-provider-anthropic`, has an example for each need. The Managed Agents `quickstart`, at `examples/managed-agents/quickstart/`, creates an environment and an agent. For timed runs, look at `scheduled-deployment` in `examples/managed-agents/scheduled-deployment/`, which creates an agent that runs on a cron schedule. Both are complete configurations you can copy and run, and both need an API key or profile for the target workspace. Make sure you pick the `quickstart` under `managed-agents/`, because the one under `organization/` creates a workspace with one member.